**Worked example: returning a chart and a report from a custom tool (Managed Agents on Amazon Bedrock, beta)**

An agent in a Bedrock session calls a custom tool that builds a sales chart and a report. The call appears as an `agent.custom_tool_use` event. The application answers with a `user.custom_tool_result` event, setting `custom_tool_use_id` (1 to 128 characters) to that event's id:

```bash
curl https://bedrock.$AWS_REGION.amazonaws.com/anthropic/v1/sessions/$SESSION_ID/events \
    -H 'Content-Type: application/json' \
    -H 'anthropic-version: 2026-10-21' \
    -H 'anthropic-beta: managed-agents-2026-04-01' \
    --aws-sigv4 "aws:amz:$AWS_REGION:bedrock" \
    --user "$AWS_ACCESS_KEY_ID:$AWS_SECRET_ACCESS_KEY" \
    -H "x-amz-security-token: $AWS_SESSION_TOKEN" \
    -d '{
          "events": [
            {
              "type": "user.custom_tool_result",
              "custom_tool_use_id": "<agent.custom_tool_use event id>",
              "is_error": false,
              "content": [
                {"type": "image",
                 "source": {"type": "url", "url": "https://example.com/chart.png"}},
                {"type": "document",
                 "title": "Sales report",
                 "context": "Figures behind the chart",
                 "source": {"type": "file", "file_id": "<uploaded file id>"}}
              ]
            }
          ]
        }'
```

The id is taken from the `agent.custom_tool_use` event itself. It can also be listed in `stop_reason.event_ids` of a `session.status_idle` event, but that event may arrive much later or not at all.

Both `content` and `is_error` are optional, and `is_error` says whether the tool execution ended in an error. Besides the image and document blocks shown, `content` accepts text blocks and web search result blocks. An image can come from a URL, from base64 data or from a previously uploaded file. A document has those three sources plus plain text, and its `title` and `context` can be omitted.

To add privileged context alongside this result, the application could append one system message event right after the tool result, as the last item in `events`. It joins the session as a `role: "system"` turn, leaves the top-level system prompt in place, and holds for this turn and all later ones. A request allows only one such event, and the model has to accept mid-conversation system messages.